**A colleague told me Chat in Claude Desktop on 3P can't do anything with scheduled tasks. I wanted to ask Claude to set one up from a chat. Is she right?**

She's right for older versions only. Before Claude Desktop 20.24353.0, Claude in a Chat conversation on a third-party (3P) deployment can't create or run scheduled tasks, and it can't even list the ones that exist.

In Claude Desktop 20.24353.0 or later, Claude can list your scheduled tasks from Chat. It can also create, change, run, and delete them, provided you approve each step. Check which version you have: on 20.24353.0 or later you can ask Claude to set one up and approve it when asked.